**Which model wrote the content after a handover**

After a model declines in a beta Messages API turn (`POST /v1/messages`), the content that follows the handover point comes from a fallback model. That model is always reported by its canonical id and never by an alias, so an application attributing the later content reads one consistent form. The value is found in `to.model` on the `fallback` content block, and `to` is an object of type `BetaFallbackInfo`.